When one component of a site's daily OEE (overall equipment effectiveness) cannot be computed, the claude-for-manufacturing plugin stores null for that component and null for the overall figure. It does not substitute 0, and it never fills the missing component with 1.0. Unscheduled overtime can push availability above 1, and that value is kept without clamping. These rules apply on the pulse day record to `availability`, `performance`, `quality` (0–1 or null) and the site-level `oee` (0–1 or null).